# Design note: publishing SPIRE signing keys for Anthropic

**Goal.** Workloads in the SPIRE trust domain `spiffe://prod.example.com` call the Claude API using Workload Identity Federation. In `discovery` mode Anthropic needs a public HTTPS location for the keys that sign their JWT-SVIDs (SPIFFE identity tokens). The SPIRE OIDC Discovery Provider supplies it by serving a discovery document and a JSON Web Key Set (JWKS).

**Hostname.** The provider is published at `https://oidc-discovery.prod.example.com`. This issuer URL tells Anthropic where to fetch keys, whereas the trust domain scopes each token's `sub` claim. Since the two are independent, the provider's hostname does not have to equal the trust domain name.

**Configuration.**

```text oidc-discovery-provider.conf
domains = ["oidc-discovery.prod.example.com"]

server_api {
    address = "unix:///run/spire/sockets/private/api.sock"
}

acme {
    email        = "platform@example.com"
    tos_accepted = true
}
```

**TLS.** Two arrangements are possible: the provider's own ACME support, or a load balancer placed in front that terminates TLS. This design takes ACME, configured in the `acme` block.

**Bundle access.** The `server_api` block attaches the provider to the privileged API socket of SPIRE Server, so the provider has to be able to reach that socket. In this deployment it can.

**Alternative considered.** A `workload_api` block, set with `socket_path` and `trust_domain`, obtains the bundle from a SPIRE Agent's Workload API instead. The design should switch to it under either of two conditions: the provider moves to a node from which the Server is unreachable, or the team decides that the provider should hold no Server API access.